How can Anthropic trust a request from an app that holds no API key? Every installed copy shows that it is an authentic, unaltered build of the registered app. It obtains a challenge from Anthropic the first time it uses Claude on that device, Apple's `DCAppAttestService` attests the device, and the verified result is traded for a short-lived access token that charges your workspace. Expired tokens get replaced automatically. This is App Attest authentication, and the beta Claude for Foundation Models Swift package handles every step once you configure it:

```swift
ClaudeLanguageModel(name: .sonnet5, auth: .appAttest(clientID: "clid_..."))
```